**Escalating a conversation carries its edits along**

A support bot starts on Claude Haiku 5.5, rewrites the opening user message after a few turns, and then escalates to Claude Opus 5.5. The escalation is no reset. Claude Opus 5.5 can read the `thinking` blocks that Claude Haiku 5.5 produced, and a model that reads another's blocks also verifies that the content before them is unchanged. The rewritten message fails that verification, which Claude's preserved thinking calls the prefix check, and the finding is `prefix_binding_mismatch`.